**Question:** I added web fetch to my Claude Messages API request and expected citations for the fetched pages to come along automatically. I'm not getting any. Is something broken?

**Answer:** Nothing is broken if your tool entry holds only `type` and `name`. On the `web_fetch_20250910` tool, citations are disabled by default, so a bare declaration like this one leaves them off:

```json
{"type": "web_fetch_20250910", "name": "web_fetch"}
```

The setting that governs them is the optional `citations` field on that same entry in the `tools` array of `POST /v1/messages`. It holds the citations configuration for fetched documents, and its type is `CitationsConfigParam` or null. To get citations for what the tool fetches, you need to supply that configuration rather than rely on the default.